**Cost per completed task divides by completions, not calls**

Cost per completed task, the figure for comparing Claude models by cost in an eval, uses completed tasks as its divisor. The run cost, which is the total for all calls in a run, is not divided by the number of calls. The reason is billing: a call that gets the task wrong is charged too. A model's wrong answers therefore raise the cost of each task that the same model does complete.